Bounding a rating between 1 and 5 in the schema itself fails with a detailed 400 error in Claude structured outputs:

```json
{ "type": "integer", "minimum": 1, "maximum": 5 }
```

Both keywords are numerical constraints, an unsupported group that also includes `multipleOf`. Arrays are limited to `minItems` with a value of 0 or 1, and other array constraints get a 400, as does a `$ref` pointing to an external address. When a schema carries unsupported constraints, most SDK helpers are able to transform it. Claude 5.5 and earlier models follow different rules in some cases.